**For aiohttp support in the `anthropic` Python SDK, I remember needing the `httpx-aiohttp` package. Still true on 1.x?**

That requirement is gone in 1.x. `DefaultAioHttpClient()`, the SDK's aiohttp-backed HTTP client, now uses an aiohttp transport that ships inside the SDK itself. The `anthropic[aiohttp]` extra keeps its name and installs only `aiohttp`.

Whether to delete an existing `httpx-aiohttp` pin depends on why it is there. Search the project for `httpx-aiohttp` and `httpx_aiohttp`. If the pin existed only so that `DefaultAioHttpClient()` would work, remove it. If other code of yours relies on the package, that exception applies and the pin stays. Calls to `DefaultAioHttpClient()` need no edit, as the class is unchanged from 0.x.